"Is there a finished one I can look at first?" asks a platform engineer whose team builds a cloud-native application. She has been asked to write rules telling the pull request security scanner which findings to disregard, and she learns better from a working sample than from a description.

The anthropics/claude-code-security-review repository, home of the Claude Code Security Reviewer Action, includes one at `examples/custom-false-positive-filtering.txt`. It is a complete example of custom false positive filtering instructions, the criteria for filtering out findings that are not real vulnerabilities, and it is tailored to a modern cloud-native application.

She can read it next to the documented format, which is plain text with the sections HARD EXCLUSIONS, SIGNAL QUALITY CRITERIA and PRECEDENTS. Her own file then gets referenced through the `false-positive-filtering-instructions` input.